**Q: Was MCP's governance model designed from scratch?**

It had precedents. SEP-932, the Specification Enhancement Proposal created on 2025-07-08 that established formal governance for the Model Context Protocol (MCP) project, said its model drew inspiration from successful open source projects like Python, PyTorch and Rust. Alongside that inspiration, the proposal highlighted three key design decisions: a hierarchical structure of roles, membership tied to individuals rather than companies, and the SEP process for managing protocol changes. SEP-932 has Final status and is preserved as a historical record, so it describes the model as accepted and does not reflect changes made afterward.